`ant profile set` accepts six keys when it writes to a profile, the named sign-in record kept by the Claude Platform `ant` CLI:

- `organization_id`
- `workspace_id`
- `scope`
- `client_id`
- `base_url`
- `console_url`

One warning applies to `workspace_id`: the write changes the profile config, while credentials issued earlier stay bound to their original workspace until `ant auth login` is run again under that profile.